The agent builder in the Claude Console, in beta for Claude Managed Agents, walks a developer through each field of an agent definition, meaning the configuration that describes an agent. The fields are the model and system prompt, MCP servers, tools, and skills. For the first of these, the developer picks a model and writes the system prompt in a full-width editor.